Prefill means ending a Messages API request with an assistant turn that you wrote yourself. Claude Sonnet 5.6 rejects a prefilled last assistant turn with a 400 error:

```text
This model does not support assistant message prefill. The conversation must end with a user message.
```

Code coming from Claude Sonnet 4.5, Claude Sonnet 4 or Claude Haiku 4.5 needs each prefill replaced according to its purpose.